**Worked example: from a new name to a deck**

This illustration follows one analyst through the Claude products described in Chapter 16 of Anthropic's guide "The AI investment firm." The analyst has been handed a new name, meaning a company to cover.

**Getting oriented.** The analyst opens Claude Enterprise and asks Claude to get her up to speed on the name. Questions in Claude Enterprise range across the firm's research, data, and documents, and the answers arrive with citations. She then asks for a draft of a first take.

**Working on the model.** In Excel, Claude for Microsoft 365 edits her model and keeps the formula relationships intact. When she asks about a figure, it cites the cells behind its answer, and when an error appears, it traces the error to its root cause. The product also works inside Word and PowerPoint, and Claude keeps the context as she moves from the model to a memo.

**Discussing the idea.** Her investment team works through the idea in a Slack thread using Claude Tag, which is @Claude in Slack. Several people can work with Claude there at once. Claude reads the thread and answers with the firm's data.

**Drafting the presentation.** Claude Slides drafts a deck from notes, reports, or earlier work in a conversation. For a one-pager or a prototype, she would instead describe it to Claude Design, which builds a first draft on the firm's design system. Either draft can be exported to PowerPoint or PDF. This step depends on her firm's settings: both products are in beta, and Enterprise admins choose when to turn them on.